Nadia maintains five small repositories that together form one product, and she launches Claude Code in each with the same custom config directory. Claude's saved notes end up split by repository, so a preference learned in one doesn't show up in the next.

Normally Claude Code derives the `<project>` folder for auto memory from the git repository. Setting the environment variable `CLAUDE_CODE_PROJECT_DIR_NAME` alongside `CLAUDE_CONFIG_DIR` changes that: Claude Code uses the given name as the `<project>` directory under `<config dir>/projects/`, no matter which repository it starts in. Every project Nadia launches with that config directory then shares a single auto memory directory.

She needs Claude Code v2.1.234 or later for this to work.